Finance staff at RAINN, the Rape, Abuse & Incest National Network, reach their accounting and personnel management tools from inside Excel, using connectors that Claude provides. CTO William Bondurant cited this while telling Anthropic why Claude fits the whole organization: it ties into RAINN's existing applications as a single suite, so RAINN avoids running a stack of separate solutions. His word for Claude's role is "connector."